**Must I send a `thinking` object to Claude Opus 5.6 at all?**

*Cleaning up a Claude Sonnet 5.5 request that used `between_tools` to skip up-front thinking. If I delete the field, does thinking go away?*

You can delete it, but thinking remains on. Claude Opus 5.6 returns a 400 error for `between_tools`, and it runs adaptive thinking whether you omit `thinking` or set its type to `"adaptive"`. This Messages API body is a valid rewrite:

```json
{
  "model": "claude-opus-5-6",
  "max_tokens": 16000,
  "output_config": { "effort": "low" },
  "messages": [{ "role": "user", "content": "..." }]
}
```

The effort level controls how much the model thinks, and `low` reduces the amount without switching it off. The `max_tokens` value of 16000 leaves room for thinking tokens, which count toward that limit.